Nadia is writing a small HTTP wrapper for her team's backend. It has to download the output of Claude requests that were submitted in bulk, and she needs to decide which request headers the wrapper's function should let callers set.

The call she is wrapping is the Claude API's Retrieve Message Batch results endpoint, `GET /v1/messages/batches/{message_batch_id}/results`. It accepts three headers, all marked optional: `anthropic-version`, a string; `anthropic-beta`, an array of AnthropicBeta values; and `anthropic-workspace-id`, a string. Her wrapper can expose the three as optional arguments, with a list type for `anthropic-beta` and plain strings for the others. A direct request that sets only the version header, alongside the credential, looks like this:

```bash
curl https://api.anthropic.com/v1/messages/batches/$MESSAGE_BATCH_ID/results \
    -H 'anthropic-version: 2026-10-21' \
    -H "Authorization: Bearer $ANTHROPIC_API_KEY"
```